**A pairing session: two engineers plan an agent with async tools**

Priya was building a Claude Managed Agents agent whose tool calls take minutes, and she wanted it to reply to users in the meantime. Tomas suggested async tools.

**Priya:** Can we use them on the Claude API?

**Tomas:** Yes, in beta, through the Managed Agents API. The same beta covers Claude Models on Google Cloud (Anthropic managed) and Claude Platform on AWS, though the supported models vary by platform.

**Priya:** What can I pick from?

**Tomas:** Fourteen models on the Claude API, and the Google Cloud list is identical. There are Claude Sonnet 5, 5.5 and 5.6; Claude Opus 4.8, 5, 5.5 and 5.6; Claude Fable 5, 5.1 and 5.2; Claude Mythos 5, 5.1 and 5.2; and Claude Haiku 5.5.

**Priya:** Claude Sonnet 5.6, then. How do I switch the feature on?

**Tomas:** Set this field when you create the session. It applies to that one session.

```json
{"async_tools": {"type": "enabled"}}
```

**Priya:** Does it have a beta header of its own?

**Tomas:** The only one listed is `managed-agents-2026-04-01`, and it's required. Beta headers are how you reach experimental features and new model capabilities ahead of the standard API.

**Priya:** Our endpoint inventory has a data handling column. What goes there?

**Tomas:** The same entry for `/v1/sessions`, `/v1/agents` and `/v1/environments`: not eligible for HIPAA, and not eligible for zero data retention, apart from self-hosted Managed Agents under Legacy ZDR.

**Priya:** Anything to read first?

**Tomas:** "Use async tools safely", especially if a tool deploys something or makes a payment.